A hiking-route recommender has a history screen showing when its agent changed a trail note and what kind of change it was. Rangers now ask to click a row and read the note's wording at that moment.

In a Claude Managed Agents memory store (beta), each row is a memory version, the immutable snapshot created by a change. To get its text, fetch that version individually. The response has the same fields as a list entry, such as `id` and `operation`, and adds the full `content` body (`Content` in C# and Go). In Python, with `version_id` taken from the clicked row and `store` as the store:

```python
version = client.beta.memory_stores.memory_versions.retrieve(
    version_id,
    memory_store_id=store.id,
)
print(version.content)
```

This works for retained versions. Each is kept for 30 days after being written, though a live memory's recent versions are kept regardless of age.